**Q: I read our issuer through Terraform and `check_jti` came back true. So every token from that identity provider can only be used once, right?**

Not every token. In the Anthropic Terraform provider's `anthropic_federation_issuer` data source, `check_jti` is a read-only Boolean that shows whether the jwt-bearer exchange enforces JTI single-use for tokens from that issuer. JTI refers to the `jti` claim, a token's identifier, and single-use enforcement is replay protection.

The limit is that the check applies only to assertions carrying a `jti` claim. Tokens that arrive without one are accepted without single-use enforcement. To know whether replay protection covers your tokens, look at both things: the value of `check_jti` and whether your identity provider puts `jti` in what it issues.